`ant auth login --profile admin --admin` signs a person with the admin role in to a Claude Console organization under a separate `ant` CLI profile called `admin`.

```bash
ant auth login --profile admin --admin
```

The `--admin` flag keeps the scopes that a sign-in already requests and adds `org:admin` to them. There is a side effect: `admin` becomes the CLI's active profile, and your other shells use it as well. Clients in those shells that rely on the active profile, the `ant` CLI among them, can run as an admin until you switch back.